Of all the `GET` requests in the Plugins API for Claude Enterprise organizations, just one kind can reach the Compliance API Activity Feed: downloading the archive of a plugin that a member owns. Fetching lists, shares or marketplaces goes unrecorded. Even for that download an entry may be missing, so its absence does not prove that nobody fetched the files. When the entry exists, it is named `claude_plugin_archive_accessed`.